A gateway, in Claude Tag's Federated agent access, is a service the organization runs itself, and it gets Claude's identity token, a signed JWT, in the `Authorization: Bearer` header of the request. The gateway verifies the token directly. AWS, Google Cloud, and an organization's own authorization server handle it differently: each receives the token in a token exchange and returns one of its own credentials.